`output_config.effort` scales thinking and tool-call depth on Claude API models that expose it, and the quality price of lowering it varies with the shape of the workload. Anthropic's published runs showed nearly flat curves for research and knowledge work, meaning accuracy barely moved as effort came down. Long-horizon coding behaved differently: every step down surrendered single-digit points of pass rate in return for a substantially lower cost per task. Curves are specific to both workload and model, so these results indicate direction only.